A help desk software team has nearly finished the Keycloak client for its self-hosted Claude Managed Agents deployment. Credentials, keys and client scopes are done, and a tool call in testing leaves an `answer` of `invalid_grant` in the deployment log. One teammate suggests looking at the audience setting.

That setting lives on the client's **Advanced** tab. To accept the workload authorization grants that the deployment signs, add a **Custom audience mapping** from the deployment's identity provider to the realm's issuer URL. A realm issuer URL looks like this:

```
https://keycloak.example.com/realms/tickets
```

The value belongs to the realm, and differs from both the deployment's issuer URL and the MCP server's URL. Changing the mapping's value is a standard test, which must produce `invalid_grant`. Clock differences can cause the same answer.